**What's the smallest Python call to Claude Opus 5.6 that won't trip any of its request rules?**

This Messages API request meets them:

```python
client = anthropic.Anthropic()

response = client.messages.create(
    model="claude-opus-5-6",
    max_tokens=4096,
    messages=[{"role": "user", "content": "Compare queues and streams."}],
    output_config={"effort": "medium"},
)
```

It is valid largely because of what it leaves out: there is no `thinking`, no `tool_choice`, no `temperature`, `top_p` or `top_k`, and no prefilled assistant turn at the end of `messages`. Adaptive thinking is still on, and `effort` controls how much the model thinks. Treat `max_tokens=4096` as a low output limit and revisit it when you copy the example. Your organization must also meet the model's data retention requirement, or the Claude API returns a 400 error.